**Q: I've built extraction pipelines for years and want to extend clinical-note-extract's validation. What validators exist today, and how invasive is adding one?**

The clinical-note-extract skill in Anthropic's anthropics/healthcare repository currently defines five kinds for a field's `check`, the rule that validates an extracted value: `terminology`, `range`, `date`, `pattern` and `enum`. The set is open-ended. Because the orchestrator's validation pass dispatches on the check's `kind`, adding a new kind means adding a branch to that pass. Nothing changes in `rules.md`, the rules that the extraction workers follow, and nothing changes in the worker's contract, since workers see a `check` but never run it.